**Pilot review in `/claude-api build-eval`**

Pilot review is how the `/claude-api build-eval` workflow gets a grading method approved for a Claude-powered app's eval. The grader runs on a handful of cases, five for example, and the results are rendered into `report.html`. The app owner opens each case and compares the grade it received with the grade they would have given. The report is where this review takes place; a summary of the scores typed into chat does not replace it.